**Mix-ups to avoid when writing `mcp_oauth` credentials for Claude Managed Agents (Ruby SDK)**

An `mcp_oauth` credential is an OAuth credential for an MCP server, kept in a Managed Agents vault through the beta `client.beta.vaults.credentials` calls. Its `auth` hash has fields that are easy to misplace.

**Putting the client secret beside the client ID.** The secret has its own hash, `token_endpoint_auth`, one level further down inside `refresh`:

```ruby
refresh: {
  token_endpoint: "https://slack.com/api/oauth.v2.access",
  client_id: "1234567890.0987654321",
  scope: "channels:read chat:write",
  refresh_token: "xoxe-1-...",
  token_endpoint_auth: {type: "client_secret_post", client_secret: "abc123..."}
}
```

**Putting `refresh_token` beside `access_token`.** The access token is a direct member of `auth`. The refresh token belongs to the nested `refresh` hash, together with `token_endpoint`, `client_id` and `scope`, as shown above for Slack.

**Confusing the two addresses.** `mcp_server_url` identifies the MCP server that the credential is meant for, such as `"https://mcp.slack.com/mcp"`, and it sits directly in `auth`. The OAuth token address is `token_endpoint`, inside `refresh`.

**Reading `expires_at` as a duration.** The field states when the access token expires, as a timestamp like `"2026-04-15T00:00:00Z"`.

**Leaving the type out of a rotation.** The `auth` hash given to `client.beta.vaults.credentials.update` still says `type: "mcp_oauth"`. A rotation after a token refresh looks like this:

```ruby
auth: {
  type: "mcp_oauth",
  access_token: "xoxp-new-...",
  expires_at: "2026-05-15T00:00:00Z",
  refresh: {refresh_token: "xoxe-1-new-..."}
}
```

This update sends the two new tokens and the new expiry. It omits the server URL, token endpoint, client ID, scope and `token_endpoint_auth` that were supplied when the credential was created.